**Intermediaries and validation failures under SEP-2243**

Intermediaries are network components such as load balancers, proxies and gateways that handle Model Context Protocol (MCP) traffic on the Streamable HTTP transport. SEP-2243, created 2026-02-04, says they MUST return an appropriate HTTP error status, for example `400 Bad Request`, when header validation fails. They are not required to send a JSON-RPC error response, whereas an MCP server rejecting the same request MUST return one. SEP-2243 is Final and preserved as a historical record, with the current specification authoritative.